**Q: I assume Claude for Manufacturing holds its bid/no-bid call until the customer has answered the open questions on an RFQ?**

It does the opposite. The plugin's `customer-inquiry-intake` skill tells Claude to recommend bid or no-bid provisionally and never to wait for answers. The recommendation names which unanswered question would change it. It is also only a recommendation: a no-bid is never asserted as a decision.

When the customer's answers do arrive, they re-enter the workflow at the extraction step, where fields are pulled into the intake form, and not at scoring. Claude then re-scores the inquiry and says what moved.